**Q: I'm new to this. If I add LetsBot to Claude, is it limited to plain text, or can it send pictures and other things too?**

It can send much more than text. The connector for LetsBot, a WhatsApp Business management platform, gives Claude ten tools for sending different kinds of messages. Plain text goes through `send_text_message`. Media and attachments have their own tools: `send_image`, `send_video`, `send_audio` and `send_file`. Two tools share a place or a person's details, `send_location` and `send_contact_card`. The remaining three are `send_template`, `send_buttons` and `send_list`, for templates, buttons and lists. A picture, for example, would use `send_image`.